"Refusal categories" is Anthropic's Claude Platform reference for the values of the refusal category, where a refusal is a request that a Claude model declined. For each value it explains three things. It says what the value covers, it identifies which models return the value, and it describes how to handle it. A developer who sees an unfamiliar category on a refusal can look the value up there.